**Areta (Claude marketplace plugin)**

Areta is a plugin listed in the Claude marketplace at claude.com/marketplace/plugins/areta. Its tagline is "Bring your real-life context to Claude". According to its listing, Areta takes conversations that were captured with the user's wearable and turns them into memories. The listing describes these memories as something the user can return to and build on.